# When Claude Code enforces marketplace policy

Claude Code installs plugins from catalogs called marketplaces. An organization can restrict them through two managed settings. `strictKnownMarketplaces` is an allowlist of marketplace sources, and `blockedMarketplaces` is a blocklist. Having registered a marketplace earlier doesn't exempt it, because enforcement isn't limited to the moment of adding.

**On a command.** Adding, updating or installing from an unpermitted location is refused with a "blocked by enterprise policy" message. When that message includes `Allowed sources: <list>`, the refusal comes from the allowlist rather than the blocklist.

**On every refresh.** The policy is checked each time a marketplace refreshes. A marketplace added in the past therefore stops refreshing once the administrator makes the policy more restrictive and it's no longer permitted.

**At load time.** The same two settings apply when Claude Code loads plugins from marketplaces that are already registered. If `strictKnownMarketplaces` doesn't include a marketplace, or `blockedMarketplaces` names it, one or more of its plugins don't load. The **Errors** tab of the `/plugin` panel then shows one of these lines:

```text
Marketplace "<name>" is not in the allowed marketplace list
Marketplace "<name>" is blocked by enterprise policy
```

A guidance line accompanies the error and separates the two causes. Under the allowlist, it shows the allowed sources or says `Contact your administrator to configure allowed marketplace sources`. Under the blocklist, it reads `This marketplace source is explicitly blocked by your administrator`. That wording tells a user whether to ask for an addition to `strictKnownMarketplaces` or a removal from `blockedMarketplaces`.